Writing unit tests for a birdwatching identification chat, a developer needs to know how many cases to mock for a turn that might get condensed midway.

For threshold compaction (Messages API beta, header `compact-2026-01-12`) with `"pause_after_compaction": True`, the keep-recent-turns pattern has three cases. They depend on the `compaction` block, which carries the summary:

1. **No block.** The response is the reply, so append it.
2. **Block with a summary.** Rebuild the history as the block plus the preserved turns, then send a second request.
3. **Block whose `content` is `None`.** No summary was written, so send the second request with the full history.

In Python, find the block and test it this way:

```python
compaction_block = next(
    (block for block in response.content if block.type == "compaction"), None
)
has_summary = compaction_block is not None and compaction_block.content is not None
```

Avoid branching on `stop_reason`, which is `"refusal"` if the summary was blocked.